`contextlib.suppress(asyncio.CancelledError)` wraps the final `await task` in the shutdown pattern for a Python `EnvironmentWorker`, the Anthropic SDK worker for self-hosted Claude Managed Agents sandboxes. Both `SIGINT` and `SIGTERM` are mapped to `task.cancel`.

```python
task = asyncio.create_task(worker.run())
loop = asyncio.get_running_loop()
for signum in (signal.SIGINT, signal.SIGTERM):
    loop.add_signal_handler(signum, task.cancel)
with contextlib.suppress(asyncio.CancelledError):
    await task
```

Cancellation lets the worker stop its in-flight work item and upload changed memory files before it exits. Do not kill the process instead.